**Redacted memory versions on Amazon Bedrock**

A redacted memory version, in the beta Claude API on Amazon Bedrock, can still be retrieved: the request succeeds instead of failing. A memory version is one entry in a memory's history, returned as a `BetaManagedAgentsBedrockMemoryVersion` object. When the version has been redacted, four of its fields are set to `null`: `content`, `path`, `content_size_bytes`, and `content_sha256`.